Pattern sheets produced by a Claude agent need to land on a textile mill's local disk. The developer uploaded inputs and listed results through `client.beta().files()`, and expected to fetch the contents from the same place.

Downloading a file from a Claude Managed Agents session (one run of an agent) uses a different namespace in the Anthropic Java SDK: `client.files().download(entry.id())`, without `beta()`. Open the download in a try-with-resources block so that it gets closed, and write `download.body()` to disk with `Files.copy`.

```java
var outDir = Files.createDirectories(Path.of("session_files", session.id()));
try (var download = client.files().download(entry.id())) {
    Files.copy(download.body(), outDir.resolve(entry.id()), StandardCopyOption.REPLACE_EXISTING);
}
```

Each `entry` comes from `client.beta().files().list(...)`, scoped with `.scopeId(session.id())` and the beta `managed-agents-2026-04-01`. Skip entries where `entry.downloadable().orElse(false)` is false, since that list also holds mounted files. The target path uses the file ID because the agent or the uploader chose the filename.